The memory store, offered in public beta for Claude Managed Agents, gives an agent somewhere to keep knowledge between sessions. It fills a gap in the default behavior: what an agent learned in earlier sessions is not visible to a new one. A store is a collection of small text documents that persist, and typical contents are per-user preferences or project context. A developer creates the store and attaches it to the sessions that should be able to draw on those documents.